Dario is a student building a climbing club app. After changing the registration form he tells Claude "make sure that's right," and no phone screen shows up for him to watch.

The live device view in Claude Code Desktop on macOS is the iOS Simulator pane, in public beta. It opens by itself when Claude runs or checks an app in a simulator, but a vague request may not be recognized as a request to run or test. Dario should say outright what he wants done and where:

```text
run the app in the iOS Simulator and tap through the signup flow
```

That wording names the action, the simulator, and the screens to exercise. If the pane still stays closed, the simulator tooling may be missing, so his next check is that Xcode and the iOS simulators are installed.